Extended thinking and tool use can be combined in the Claude Messages API, subject to two rules. A request that forces a tool call while `thinking.type` is `"enabled"` returns an error. Thinking between tool calls is also not part of the default behavior and needs a beta. These rules apply to the deprecated `budget_tokens` mode used with earlier models, which Claude 4.7 and later models do not support at all.